**Q: Long Claude Code chat in VS Code. Is there a keyboard way to jump between my own messages?**

The Claude Code VS Code extension has **Go to Previous Prompt** and **Go to Next Prompt**, which scroll the conversation to your previous or next prompt. On Mac, press `Cmd+Option+Up` or `Cmd+Option+Down`. On Windows and Linux, press `Ctrl+Alt+Up` or `Ctrl+Alt+Down`.

The commands require Claude Code v2.1.339 or later with the **New Look** setting (`claudeCode.newLook`) on, which changes the design of the chat panel and sessions list. The shortcuts also require Claude to be focused, so run **Focus Input** first if you are in the editor.